**What fields go in the JWT for a Zoom Video SDK session?**

Five fields appear in both generator examples of the Session Join Pattern guide, part of the partner-built Zoom plugin in Anthropic's knowledge-work-plugins repository. `app_key` holds the SDK key, `iat` is the issued-at time, `exp` is the expiry time, `tpc` is the session name, and `role_type` sets the user's role. The guide's Python version builds the payload like this:

```python
payload = {
    "app_key": sdk_key,
    "iat": iat,
    "exp": exp,
    "tpc": session_name,
    "role_type": role_type,  # 0=participant, 1=host
}
```

The SDK secret is not one of the payload fields. It is passed separately to sign the JWT (JSON Web Token), which is required in order to join the session.